Lower latency and lower cost on Claude Opus 4.8 can come from the model doing only the job it was given and adding nothing extra. That restrained behavior appears at the `low` and `medium` levels of the effort parameter, which sets intelligence against token spend. Claude Opus 4.8 adheres to its effort level strictly, and the adherence is most pronounced at the bottom of the range. Be aware that a moderately complex task at `low` may be under-thought.